A Claude Code keybinding that never fires may have been parsed as a two-step chord by accident. Take the entry `ctrl+ k`: Claude Code treats `ctrl+` as the first keystroke and `k` as the second, and nothing you can press matches that first part alone. Writing `ctrl+k` with no gap repairs the binding. The cause is a space next to `+` in the key string, one of the errors detailed when Claude Code starts with `--debug`.